**What a custom OpenTelemetry collector for Office agents receives**

The custom OpenTelemetry collector for Office agents, Claude's Microsoft Office add-in, gets all span attributes, and none are redacted or filtered. That includes attributes carrying user-generated content: prompt text, tool inputs and outputs, document URLs, and filenames. The organization owns this data. One thing is left out of the emitted span data, which is the assistant's response text. Custom collectors are offered to Claude Enterprise organizations and to direct-provider deployments using Amazon Bedrock, Google Vertex AI, or a gateway.